`BetaManagedAgentsAutoPolicy` is the C# SDK type for the `auto` permission policy in Claude Managed Agents (beta). Under this policy a tool call can pause and wait for your approval. The loop that reads the session's event stream has to answer those paused calls. The policy can be set as the agent toolset's default:

```csharp
var toolset = new BetaManagedAgentsAgentToolset20260401Params
{
    DefaultConfig = new() { PermissionPolicy = new BetaManagedAgentsAutoPolicy() },
};
```